# Troubleshooting DirectoryAdded hooks in Claude Code

`DirectoryAdded` is the Claude Code hook event for working directories added during a session. These are the common surprises.

**The hook never ran.** Check how the directory was added, because three cases don't fire the event:

- It was passed with the `--add-dir` startup flag. The `SessionStart` event covers those directories, so put the setup in a `SessionStart` hook.
- It was added on the Workspace tab of `/permissions`.
- It was already a working directory, or it sits inside one.

**The directory was usable before the hook finished.** This is expected. Claude Code completes the add at once and leaves the hook running in the background under the 600-second default timeout.

**The hook tried to reject the directory and was ignored.** `DirectoryAdded` has no decision control. The add has already completed by the time the hook runs, and Claude Code throws away the `continue` field of its JSON output.

**The `systemMessage` never appeared on screen.** Where output goes depends on the `source` value in the hook's input, which records how the directory was added:

| `source` | What happens to hook output |
| :- | :- |
| `slash_command` (`/add-dir`) | When a hook returns a `systemMessage` or fails, Claude reads that value and the failure count. You see only Claude's reply. Full failure output is in the debug log. |
| `register_repo_root` (SDK control request) | `systemMessage` output and failure output are written only to the debug log. |

**Claude replied without a prompt after `/add-dir`.** A hook either returned a `systemMessage` or failed. In the `slash_command` case Claude responds without waiting for your next prompt. Open the debug log for the complete failure output.